**The Circleback plugin for Claude Code**

Circleback is a plugin listed in the Claude plugin marketplace, where it is described as a "conversational context integration." Conversational context here means the record of a person's exchanges with others. The plugin brings four kinds of that material directly into Claude Code: meeting notes, transcripts, emails and calendar events.

**What the search covers**

According to Circleback's listing, search runs across the user's entire conversational history. The listing names three purposes for such a search:

1. Finding relevant context from past meetings.
2. Reviewing action items, the follow-up tasks that come out of a conversation.
3. Recalling what was discussed with specific people or companies.

Each purpose starts from a different place. The first begins with a need for background from earlier meetings, the second with the tasks those conversations produced, and the third with the name of a person or a company.

**How the plugin connects**

The Circleback plugin connects to Circleback's hosted MCP server. MCP stands for Model Context Protocol, and the MCP server is the service on the other end of the plugin's connection. That connection uses OAuth authentication, which the listing calls secure. "Secure" is the listing's own description of the authentication method.